A `rescue` clause around a Claude API call often needs to branch on what went wrong. In the Anthropic Ruby SDK, that branching can rely on Symbols like `:overloaded_error` and `:rate_limit_error`, with a default branch for other values. They come from the `.type` field, which `Anthropic::Errors::APIStatusError` exposes for programmatic error classification.

```ruby
begin
  client.messages.create(...)
rescue Anthropic::Errors::APIStatusError => e
  case e.type
  when :rate_limit_error then puts "Rate limited"
  when :overloaded_error then puts "Overloaded"
  else puts "Other error: #{e.type}"
  end
end
```